Some organizations have compliance settings that reserve deletion of projects in the new projects experience for keys created inside that organization. A Claude Compliance API delete sent with another key fails with a 403, and the project delete's message ends with `Nothing was deleted.` Switching to a Compliance Access Key whose coverage is limited to the organization holding the project resolves it. The response is recognizable by the code `organization_requires_own_api_key` in `error.details.error_code`.